# Worked example: a Team plan organization upgrades to Claude Code 2.1.321

Priya administers Claude Code for a company on the Team plan. After the upgrade to version 2.1.321 (November 9, 2026), three tickets reach her.

**"My personal Max account moved off Fable 5.1, but my work account didn't."** Both results fit the release. It moved saved Fable 5.1 picks to `fable` immediately on Pro and Max plans, but on Team and Enterprise plans only once the organization allows it. Priya weighs the new default Fable model, Claude Fable 5.2 (`claude-fable-5-2`): 1M context, $8/$40 per Mtok (million tokens), and $0.20/Mtok for that model's cache reads, so 10 million cache-read tokens cost $2. She tells the developer that `/model claude-fable-5-1` switches back to Fable 5.1.

**"My plugin's options vanished."** This developer had added a marketplace from an undeclared source under a name that the company declares in the managed `extraKnownMarketplaces` setting. Version 2.1.321 stopped a declared name from being added from another source, hid entries from elsewhere, and reinstalled the plugins the declared marketplace lists from that marketplace. In such a take-over, saved data is set aside for `cleanupPeriodDays`, and options and secrets are set aside until the developer runs `claude plugin restore-set-aside`.

**"A mod switched on with no prompt, though we manage the sandbox settings."** A mod is an extension loaded into Claude Code. The developer was in auto mode, where, as in bypass mode, mods that Claude writes were changed to turn on without asking, even under managed `allowUnsandboxedCommands: false` or `allowManagedDomainsOnly`. In `dontAsk` mode those mods would not have loaded.